A systems administrator was preparing laptops for new hires and kept a setup script for Claude Code. The script repeated the same configuration command line after line, once for every value he wanted to put in, and the cleanup script repeated the removal command just as often.

A change in Claude Code 0.2.37, released on April 2, 2025, let him collapse those lines. From that release, both `claude config add` and `claude config remove` accepted multiple values in one call. The values could be separated by commas or by spaces, so he could pick whichever style read better in his script. One `claude config add` call could carry several values that had each taken a line, and one `claude config remove` call could take several values back out.